Three classifiers run side by side at a camera drone manufacturer: one for English tickets, one for German and one for Japanese. Sales is about to open in Brazil and Korea, and the developer is choosing between training two more or pushing every message through a translation step first.

Those two options are what traditional machine learning typically requires: a separate model or an extensive translation process for each supported language.

Classifying the tickets with Claude through the Claude API offers a third option. Claude's multilingual capabilities let it classify tickets in various languages with no need for separate models or extensive translation processes. The developer keeps one list of categories, such as hardware problem or returns and exchanges, and sends Claude each ticket in the language the pilot wrote it. This streamlines support for a global customer base.